The cost figure on a geospatial-mapping job keeps climbing for a while after the agent has hit its spending limit. The job uses async tools, and its developer wonders whether the limit applies to tools at all.

It does, with an exception for work already under way. In Claude Managed Agents (beta), a session budget caps list cost, the session's consumption priced at public list rates, and is checked before each model request. In a session with async tools, the platform also checks the cap before each tool call. Once the session reaches the cap, new calls don't run.

Open work is different: it can add to list cost until it ends. That includes a call that you allow while the session is at the cap. The climbing figure is consistent with this rule, so size `max_list_cost` with room for open calls, and weigh that cost before approving one at the cap.